A university research computing administrator limited Claude Desktop to each lab's project folders so that support staff know where the work lives. A graduate student then asks why, after an update, the file browser and the git view in the Code tab stick to those same folders.

The behavior is intended. On third-party (3P) deployments, Claude Desktop v1.37937.0, released on 2026-08-25, changed the Code tab's file pane and git panel to follow the administrator's `allowedWorkspaceFolders` setting. From that version, the setting governs those two views. If the student needs a repository that sits elsewhere, there are two ways forward: the repository moves into an allowed folder, or the administrator adds its location to `allowedWorkspaceFolders`. An administrator who wants both panels to follow the setting needs devices on v1.37937.0 or later.